A team running many agents on a self-hosted Claude Managed Agents server might decide that only some of them need their sessions reviewed. Trimming the list is a supported way to pay less, because reviews are billed calls to Claude Haiku 5.5. The person who can do it is an administrator, who selects fewer agents for risk detection to review.